**I don't want my best customer getting the same stiff reminder as the guy who's always late. Does Claude send one template to everybody?**

No. In the `/plan-payroll` workflow of the Claude for Small Business plugin, Claude reads each overdue invoice, scores the customer on how they've paid before, and ranks the overdue list. Each reminder is calibrated to that history, so someone who normally pays on time gets a friendly note and a repeat late payer gets a firmer one.

You then read every draft, change what you like, approve, and tell Claude which reminders to send. Some permission settings let Claude go ahead without asking, so check yours and set Claude to ask first for customer messages.